**Q: Our team already leans on Intapp Celeste workflows every day, and we've started using Claude projects too. Am I right that the Intapp Celeste connector is supposed to bring those two together?**

Yes, that is its stated purpose. According to its Claude Marketplace listing, the Intapp Celeste connector is meant to make the workflows that users rely on from Intapp Celeste available to integrate into their Claude projects. The listing attaches a governance claim to that aim. Its exact sentence is: "Ensure the workflows you rely on from Intapp Celeste are available to integrate into your Claude projects with the governance your clients demand." The governance it refers to is what the user's own clients demand.